**My app loads its key itself. Can I skip the environment variable?**

*Chatty question, sorry. My program already reads its settings at startup, including the Claude key, and exporting `ANTHROPIC_API_KEY` just for one library feels clumsy. Is the environment the only way in?*

It isn't. The Anthropic C# SDK lets you set `AnthropicClient` options directly in an object initializer:

```csharp
using Anthropic;

AnthropicClient client = new() { ApiKey = "my-anthropic-api-key" };
```

Replace the placeholder string with the value that your program loaded. The two styles can also be mixed on one client: for example, assign `ApiKey` in code while the base URL comes from the `ANTHROPIC_BASE_URL` environment variable. Manual configuration, environment configuration and a combination of them are all supported.